Ravi maintains an open-source library and is traveling with a device that has no compilers, no checkout, and no development tools. A bug report arrives, and he wants Claude Code to work on the fix without him renting and configuring a server.

Claude Code cloud sessions suit two situations, and Ravi is in both: wanting commands to run in a VM without provisioning infrastructure, and delegating tasks from a device with no local development environment. By default, a cloud session runs its shell commands and file edits in an isolated virtual machine that Anthropic manages, so there is no setup effort and no Docker requirement. Ravi needs a Claude subscription, and because his library is in a GitHub repository, he also needs a connected GitHub account.